Mei, a freelance photographer on Claude Max, notices that an answer involving a web search refers to her city even though she never typed it. She wonders how Claude knew and how precise that knowledge is.

In Claude's consumer products, such as Claude Free, Pro and Max, a product feature that benefits from location data may lead Claude to use the user's IP address to work out a coarse-grained location. Coarse-grained here means the city/region level. This applies when she uses such a feature, and web search for local results is one example.

The use is optional. Mei can disable it from her privacy dashboard, and for the mobile app or browser extension she manages location access on the device. Anthropic's separate country/region-level inference for security and anti-abuse stays on regardless.